**Research preview steps come ahead of the compromise steps**

The research preview tunnel response is the first procedure to follow for certain compromised MCP tunnels in Claude Enterprise. It applies when the tunnel's page displays a **Beta** badge, displays a **Beta token**, or lacks a **Connect tokens** section. The compromise response follows it. One exception prevents a loop: responders who were sent to the compromise response by the research preview steps skip this detour.